Linking a Claude Console organization is the step that claims a Claude plan's monthly Claude Platform allowance. On Team, the place to do it is Organization settings > Billing; on either Max or Ultra, it is Settings > Billing. This link is how subscribers claim the monthly API credits that Anthropic added to the Max, Ultra, and Team plans in October 2026.